Support questions at a dishwasher manufacturer all go to Claude with the same long repair manual attached, and finance has asked what the repeated material costs. The developer remembers a discount percentage from a colleague and nearly applies it to every model under test.

The numbers he needs are the prompt caching rates, the separate prices for cache writes and cache reads. They are listed on the Claude Platform Pricing page, the full price list, at https://platform.claude.com/docs/en/about-claude/pricing.

A remembered percentage would mislead him, because the cache read price differs by model. On Claude Sonnet 5, per million tokens, a 5m cache write costs $2.50, a 1h cache write costs $4, and a cache read costs $0.20, which is 10% of the $2 input price. Reads cost 5% of base input on Claude Sonnet 5.6 and 2.5% on Claude Fable 5.2.